**Q: Our returns bot runs on the Claude API. A customer described his rain jacket, then asked "Can I still return it?" and Claude had no idea what he meant. Is this a bug?**

Probably not. Check whether your app sent only that last question. The Claude API doesn't remember earlier messages, so a request containing just "Can I still return it?" gives Claude nothing to connect "it" to. The message about the rain jacket, its delivery date and its condition was never part of that request.

The fix is to send the whole conversation with each new message: the customer's first message, Claude's reply to it, and then the new question. With all of that in the request, Claude can tell that "it" is the jacket.